A firmware engineer works in a codebase that uses a version control system other than git, so his team configured a `WorktreeCreate` hook to give each Claude Code background session an isolated directory. He runs `claude rm <id>` on a finished session and sees a message about `files that weren't checked against a repository`.

`claude rm` prints this when files are still present in the session's worktree directory and one of two things is true: the directory sits outside any git repository, or a `WorktreeCreate` hook manages it. His setup is the second case.

Before clearing anything, he should copy out every file he wants to keep. Once those are saved, he can remove the directory himself and run `claude rm <id>` a second time.